An IT administrator at a logistics company has inherited a Claude Enterprise tenant from a colleague and wants to see how people have been grouped for access before she changes anything. She also has one group's ID from an old ticket and wants that record by itself.

The Claude API's beta Organization endpoints cover both needs. RBAC Groups in the Claude Enterprise tenant come back from the list call, and the second call takes a group ID in the path and returns that one group:

```
GET /v1/organizations/rbac_groups
GET /v1/organizations/rbac_groups/{rbac_group_id}
```

She can run List RBAC Groups first for the whole picture, then Get RBAC Group with the ID from the ticket in place of `{rbac_group_id}`.